**The `mcp_elicitation_not_found` error code on Amazon Bedrock**

A 400 error from the beta Managed Agents Send Events endpoint on Amazon Bedrock, with `mcp_elicitation_not_found` in `error.details.error_code` when details are present, means that the answered id matches no `agent.mcp_elicitation` event in the session. A valid id begins with `sevt_`, has 1 to 128 characters, and goes in `mcp_elicitation_id`. Beside it sits `response`, an object typed `accept`, `decline` or `cancel`. These fields, sent by an application signed in as the session's creator, form a `user.mcp_elicitation_response` event.

```json
{
  "events": [
    {
      "type": "user.mcp_elicitation_response",
      "mcp_elicitation_id": "sevt_...",
      "response": {"type": "decline"}
    }
  ]
}
```